The organizer of an evening coding club for adults wants members to build a small gardening-advice bot next week. None of them has called a language model from code, and he needs a running order for the first session.

Two pages on Claude Platform supply it. The starting page for building with Claude, platform.claude.com/docs/en/home, lays out three steps:

1. Choose a model.
2. Pick how to build.
3. Install an SDK, a library for calling Claude from code.

The Quickstart at platform.claude.com/docs/en/get-started comes next and shows how to make a first API call in minutes.

For the first step, anyone unsure which model to use is advised to start with Claude Opus 5.6 (`claude-opus-5-6`) for most workloads. An organization that uses zero data retention should check the data retention requirements before choosing it. The remainder of the session can go to writing the bot's gardening prompt.